**Questions and answers: dispositions, disposition sets and engagement records**

These answers describe the Zoom Contact Center API as inventoried in the Contact Center reference of the partner-built Zoom plugin in anthropics/knowledge-work-plugins.

**How many operations does the Dispositions tag have?**
It has 10, divided evenly between two resources: dispositions and disposition sets.

**Which calls manage individual dispositions?**
Listing and creation happen at `/contact_center/dispositions`, where GET is `listDispositions` and POST is `createDisposition`. A particular disposition lives at `/contact_center/dispositions/{dispositionId}`, which accepts GET (`getDisposition`), PATCH (`updateDisposition`) and DELETE (`deleteDisposition`).

**Where are disposition sets found?**
They are nested beneath the same prefix. GET on `/contact_center/dispositions/sets` lists them (`listSets`), and POST creates one (`createSet`). For a single set, the path is `/contact_center/dispositions/sets/{dispositionSetId}`, with `getSet` for GET, `updateSet` for PATCH and `deleteSet` for DELETE. The operation IDs for sets omit the word "disposition".

**Does an engagement support the same item-level methods?**
Only two of the three. The path `/contact_center/engagements/{engagementId}` takes GET to get an engagement (`getEngagement`) and PATCH to update it (`updateEngagement`). None of the 8 operations in the Engagements tag is a DELETE, whereas both dispositions and disposition sets have one.

**What do the three resources share?**
All of them are updated with PATCH on an item path that ends in an ID placeholder: `{dispositionId}`, `{dispositionSetId}` or `{engagementId}`. Requests are made against the base URL `https://api.zoom.us/v2`.